An analyst at a family office opens a what-if grid in a buyout workbook and finds 21.4% in all twenty-five cells, whatever exit price the column heading shows.

According to the lbo-model skill in Anthropic's financial-services repository (model-builder plugin), identical values across a sensitivity table mean the formula isn't varying with its inputs. The fix is mixed references, which lock only the column or only the row: `$A5` for the row input and `B$4` for the column input.

The skill's checklist for LBO (Leveraged Buyout) models has Claude confirm three things about the data cells. Each contains a formula rather than a hardcoded number. Each shows a different value. The values move in the expected direction; for example, a higher exit multiple gives a higher IRR, the internal rate of return.